# Questions about DMs, memory and reach in Claude Tag

**Does a one-to-one DM with Claude Tag use my team's tools?**
No. Claude Tag, which is Claude in Slack, treats DM access as yours: it uses your own claude.ai connectors, shows the work only to you and bills your seat. In a channel, access belongs to the channel, with admin-set connections and billing to the organization.

**Will a preference I state in a DM shape the team's channel?**
A one-to-one DM sits outside channel and workspace memory. To change a channel's format, tone or when Claude responds, say so in that channel and ask Claude to remember it. Any member can do this:

```text
@Claude remember for this channel: keep replies to three sentences unless someone asks for detail.
```

**How far does that memory spread?**
It covers that channel alone. The whole workspace gets it only when Claude saves it as a workspace note from a public channel.

**Can Claude search more of Slack from a DM?**
Search reaches the workspace's public channels the same way from either place. What a DM adds is an answer that only you see. Name the channel in your message, for example `summarize the last week of #product-feedback`.

**Why does workspace search fail in one particular channel?**
Check whether the channel includes guests, because workspace search is unavailable there. Ask from a DM or from a channel without guests.

**Can I DM Claude about a private channel it was invited to?**
No. Being invited lets Claude work within the private channel, but it can't read those messages from a DM or from any other channel. Ask the question in the private channel itself.